Some tool and approval code blocks, for example a function that waits synchronously for someone to type yes or no. In a Rust client for Claude Managed Agents (beta), running such code in the loop that reads a session's events stops that reading until it returns. Slow work generally moves into `tokio::spawn`, but blocking code has its own destination, `spawn_blocking`.

```rust
while let Some(event) = stream.try_next().await? {
    spawn_blocking(move || {
        // blocking work for `event`
    });
}
```